Toolchain verification is one of the built-in approaches to checking work in Claude Code, as described in Delba de Oliveira's July 22, 2026 article on verification loops. Claude aims to catch and act on error codes and warnings from any tool the developer provides, such as a linter. A good practice is to list the exact build and test commands in the project's CLAUDE.md file so Claude doesn't have to infer them.